`response.content` in the Anthropic Python SDK is the list of content blocks in a Claude API reply. With thinking and tools enabled on Claude Sonnet 5.5, code iterates over it and branches on `block.type`. A `thinking` block has `block.thinking` and `block.signature`, a `text` block has `block.text`, and a `tool_use` block has `block.name`, `block.input` and `block.id`. The response itself carries `response.id`, `response.stop_reason` and `response.model`.

```python
for block in response.content:
    if block.type == "thinking":
        print(block.thinking, block.signature)
    elif block.type == "text":
        print(block.text)
    elif block.type == "tool_use":
        print(block.name, block.input, block.id)
```